Shoppers at a hardware store's help kiosk stand waiting after asking, "Do you have more of the paint I bought last spring?" Each of the kiosk's three lookups is quick when timed alone, so the developer is puzzled by the delay.

The cause is how standard tool use works on the Claude API: every tool call is a round trip. Claude calls a tool, the result lands in Claude's context, Claude reasons about it, and only then calls the next tool. The kiosk's chain is read profile, look up orders, check inventory, which makes three round trips, and each one adds latency and tokens.

Programmatic tool calling is the alternative for many sequential calls. Claude composes the calls into a script that runs in the code execution container, and only the script's final output returns to Claude.